Elena has to show her manager on Friday which model and prompt produce acceptable contract summaries, and a raw results table won't persuade anyone. The Claude Cookbook guide "Summarization with Claude" (August 7, 2024) turns results from Promptfoo, an open source LLM evaluation toolkit, into three views in Python. The pass rate for each model and prompt pair is the share of rows labeled PASS in that pair's result column, named `col`:

```python
pass_rate = (df[col] == "PASS").mean()
```

Those rates go into a grouped bar chart titled "Pass Rate by Model and Prompt". A seaborn box plot shows how the numeric scores are spread, and pandas supplies count, mean, standard deviation, minimum, quartiles and maximum:

```python
score_cols = [col for col in df.columns if col.endswith("_score")]
sns.boxplot(x="variable", y="value", data=df[score_cols].melt())
summary_stats = df[score_cols].describe()
```